A developer's token script prints a valid credential in his own terminal, yet Claude Code keeps reporting `Server rejected the Authorization header minted by the configured headersHelper` for the team's MCP (Model Context Protocol) server, which is defined in the project's `.mcp.json`. His shell test may not match what Claude Code actually does.

The `headersHelper` is the command that supplies the server's `Authorization` header. To debug it, he should run the command the way Claude Code runs it: from the directory Claude Code runs it in, with the environment variables Claude Code sets for it, and without the credential variables Claude Code removes for a server that comes from a project `.mcp.json`, a plugin, or a project agent file. Under those conditions he checks that it prints an `Authorization` value the server's endpoint accepts. After the fix, he selects the server in `/mcp` and chooses **Reconnect**.